`inferenceVertexWorkforceAudience` is a string key in Claude Desktop on 3P, called "Workforce Identity audience" in the app and available since version 1.10628.0. It holds the workforce-pool provider audience. Once it is set, sign-in no longer relies on a Google identity: it uses the organization's own identity provider (IdP) plus an exchange at GCP STS (Security Token Service). The key is consent-required, so a value delivered by a bootstrap server may need user approval first.